An agent that manages water treatment for hotel pools adjusts dosing pumps when Claude asks it to. With a backup model switched on for declined requests, the Rust developer worries about acting on instructions left by the model that backed out.

The concern is valid for server-side refusal fallbacks, the Claude API beta enabled by `server-side-fallback-2026-07-01`. In the Rust SDK (the `anthropic` crate, in beta), a reply can contain a block where `block.kind() == "fallback"`. Thinking and tool calls ahead of that block came from the model that refused.

1. Locate the `fallback` block in `message.content`.
2. Delete the thinking and tool calls that come before it.
3. Leave the `fallback` block where it is.
4. Only then call `tool_uses()` to get the tool calls, or `add_message()` to append the reply to the conversation.